**Q: How should a Small Business plugin skill handle a mailbox search that comes back with nothing?**

It should cross-check before reporting nothing. The "Absent is not zero" file in Anthropic's Small Business plugin points out that an empty result and a failed query look identical. If a label search returns zero but the label itself reports messages, the query is wrong, not the mailbox. The file records a case in which a label search by ID returned nothing and the skill concluded there were no leads in the inbox, while 201 real inquiries sat under that label. It treats "no results" as a claim about the business, one that deserves the same scrutiny as any other.